**Adaptive thinking in computer use**

Extended thinking is reasoning that Claude carries out before it acts. One way to control it is to set a thinking token budget by hand. Adaptive thinking replaces that budget: Claude determines for itself when to think and how much, according to the complexity of each request. In computer use, where the model operates an interface through screenshots, clicks and keystrokes, this gives it room to work out what the screen shows, plan an interaction of several steps, and correct itself before committing to an action.

The developer still influences depth through an effort level. Anthropic's article "Best practices for computer and browser use with Claude", dated May 13, 2026, lists five levels: low, medium, high, xhigh (with Claude Opus 4.7) and max. More thinking buys more reasoning per action and is paid for in output tokens, latency and cost.

Anthropic's tests showed that the returns diminish. Across end-to-end UI automation tasks, the Claude 4.6 models at medium effort came close to the highest task success rate while producing roughly half the output tokens of high, and performance somewhat plateaued above medium. When tasks were retried, medium and high converged to the same success rate. High may therefore help on a first try, while medium may get there as reliably over several attempts at lower cost.

At the top of the scale, the article's guidance for the 4.6 models advised against max for computer use. In testing, max added output token cost with no gain in accuracy over high. Anthropic's explanation was that UI tasks are primarily perceptual rather than deeply logical, so the extra reasoning budget goes unused or leads to overthinking. The company added that this advice will change as models evolve.